**Q: On a matter before an EU regulator, my understanding is that the privilege-log-review skill sends every in-house counsel email to an attorney, however clearly legal it looks. True?**

True. In Anthropic's claude-for-legal repository, the litigation-legal plugin's privilege-log-review skill has a ✅ "confidently privileged, no flag" tier designed to bypass attorney review. When the jurisdiction is non-US or the matter touches EU regulators, that tier doesn't exist for in-house communications. Everything goes to 🟡 "flag for attorney review with jurisdiction note", with review by a litigation specialist in that jurisdiction before privilege is asserted. More broadly, Claude is told never to call an in-house counsel communication "confidently privileged" without stating which privilege regime applies.